Jonas splits his week between customer support and product analytics, so his company's Claude Enterprise administrator has put him in two groups with different custom roles. The support role has few models and a low effort cap, meaning less computation per response. He assumes the stricter role wins and is surprised to see more options than his support colleagues.

Claude Enterprise combines model settings across roles the way it combines other role permissions. Model access is additive: Jonas can use every model granted by any of his roles, as long as it's enabled at the organization level. Effort limits take the highest cap: for each model, he gets the highest maximum effort level that any of his roles allows. That level never exceeds the organization's cap for the model. A model the analytics role grants stays available to him even if the support role omits it.